**Q: Which settings do I actually need if I want full control over the model people run in Claude Code? There seem to be a lot of them.**

Each one covers a different gap, so full control comes from combining them:

- `availableModels` restricts the named models users can switch to.
- `enforceAvailableModels` extends that allowlist to the Default option.
- `deniedModels` and `availableModelsMatch` block specific versions that an `availableModels` entry would otherwise permit. Both need managed settings and Claude Code v2.1.283 or later.
- `model` picks the model a session starts on, without enforcing it.
- `ANTHROPIC_DEFAULT_SONNET_MODEL`, `ANTHROPIC_DEFAULT_OPUS_MODEL`, `ANTHROPIC_DEFAULT_HAIKU_MODEL` and `ANTHROPIC_DEFAULT_FABLE_MODEL` decide what the matching aliases resolve to, and which version the account-type default uses.